**Idle session, unfinished run**

An idle can reach the client while a dynamic workflow run still has work left, and Claude Managed Agents (beta) allows it in two ways. If the run is running, the idle has the stop reason `requires_action`: no thread is working and one waits on the client. If the run is paused, it no longer props the session up, which is how a break-on-idle loop ends up leaving early. The difference comes down to one rule: a running run keeps the session status at `running`, and a paused run does not.